**Can I see which cost code a user attached to their Claude Code session?**

*Our engineers label their local Claude Code work with cost codes. Does the Compliance API expose those labels anywhere?*

Yes. Those labels are called tags. In eligible Claude Enterprise organizations, users can set tags, such as a cost code, on a local Claude Code or Cowork session (one running on their own machine), provided the session isn't in a claude.ai project.

All three local session endpoints of the Compliance API (list, retrieve, and messages) return them in a `tags` object:

```json
"tags": {
  "cost_code": "CC-4410"
}
```

The format matches the `tags` object on a chat, so code that already parses chat tags from the Compliance API can handle the same shape here.